`system` and `description` are two text parameters of Update Agent (`POST /v1/agents/{agent_id}`) in the Claude Managed Agents beta. `system` is the agent's system prompt and takes up to 400,000 bytes of UTF-8 text. `description` has a maximum length of 2048. Both follow the same rule: omitting the parameter preserves the stored value, and sending an empty string or null clears it.